When Claude generates both a workbook and a slide deck about one portfolio, the two files should rest on identical data. The Claude Cookbook's financial Skills notebook achieves this by reading or computing totals, returns, Sharpe ratio and beta in Python and inserting them, preformatted, into the prompts for the `xlsx` (Excel) and `pptx` (PowerPoint) skills. The five largest positions come from the pandas call `nlargest`, and f-string format specifiers set separators and decimals.

```python
portfolio_df.nlargest(5, "market_value")
f"""${portfolio_data["total_value"]:,.2f}"""
f"""{portfolio_data["performance_metrics"]["beta"]:.2f}"""
```